**Can Agent Skills be tried without an SDK?**

Yes. A developer who has `curl` and `jq` can use those two tools in place of a client SDK for their language; either option meets the tooling requirement for a first request with Agent Skills in the Claude API. Agent Skills extend Claude with expertise for work such as building presentations. Basic familiarity with making API requests is assumed on both routes. So is an account, created by signing up at platform.claude.com, which is the Claude Console account.